One cent separated the cheapest and the dearest result for one caching option in a Claude Sonnet 5 triage job: $0.70 USD per session with no pauses and $0.71 USD with 10% of turns paused. Across that same range, Anthropic saw the Claude API's 5-minute prompt cache go from $0.60 USD to $0.99 USD, a rise of 39 cents. An uninterrupted session favored the shorter setting by ten cents. The option whose cost stayed nearly flat was the 1-hour cache duration.